**Might some Claude features stop working once we use our own encryption key?**

*I pictured it as an invisible storage setting that nobody on the team would notice.*

Features can be affected. With customer-managed encryption keys (CMEK), Anthropic encrypts certain data at rest with a key that you hold in your cloud, and the product you use decides three things: what your key encrypts, what stays under Anthropic's key, and which features turn off or change.

Anthropic documents CMEK coverage separately for Claude Platform and Claude Enterprise, and you can look up individual features for each. Check the features your team depends on first, because you can't remove or replace the key after attaching it.